**I'm guessing each raw Zoom video frame tells me its own size and orientation, so I don't have to track those separately. Right?**

Right. In the Zoom Windows Meeting SDK, a frame is a `YUVRawDataI420` object, and the raw video capture guide in the partner-built Zoom plugin (Anthropic's knowledge-work-plugins repository) reads those properties straight from it:

```cpp
int width = data->GetStreamWidth();
int height = data->GetStreamHeight();
int rotation = data->GetRotation();
```

The rotation is 0, 90, 180 or 270 degrees. The image data is in YUV420 (I420) format, which splits a picture into three planes: Y for brightness, and U and V for color. You reach them through `GetYBuffer()`, `GetUBuffer()` and `GetVBuffer()` on the same object.